**Why httpx-aiohttp is vendored**

httpx-aiohttp is included in the Anthropic SDK for Python as vendored code, meaning that its files are copied into `src/anthropic/_vendor/httpx_aiohttp/` instead of being declared as a package dependency. The reason given in that directory's NOTICE.md is installation: with the code vendored, the SDK's `aiohttp` extra resolves from any package index. The library supplies the transport behind `DefaultAioHttpClient`.